**`ANTHROPIC_CUSTOM_HEADERS`: one `Name: value` per line**

`ANTHROPIC_CUSTOM_HEADERS` attaches HTTP headers of your choosing to the Claude API requests that the `ant` CLI makes. The variable holds one header on each line, in the form `Name: value`:

```bash
ANTHROPIC_CUSTOM_HEADERS="X-Team: docs
X-Environment: staging" ant models list
```

Two conditions apply. You need the latest version of `ant`, and on Claude Models on Google Cloud (Anthropic managed) the CLI ignores the variable, which leaves custom headers unavailable there.